Nothing prints when a Ruby loop over a Claude API response filters with `block.type == "text"`, because the Anthropic Ruby SDK reports block types as Symbols and the String never matches. Removing the filter creates another bug: `message.content` can mix TextBlock, ThinkingBlock, ToolUseBlock and other objects, and `.text` on a non-TextBlock raises `NoMethodError`. Keep the filter and compare with the Symbol `:text`.

```ruby
message.content.each do |block|
  puts block.text if block.type == :text
end
```